Slack and GitHub credentials for the daily-brief quickstart (anthropics/claude-quickstarts) are held in a vault described by `vault.yaml`. Its deployment file points to the agent and environment by file path, but the vault is attached differently, because a Claude Managed Agents deployment takes vault IDs, not a file reference. The order is that `ant apply` creates the vault first, and then `agents/setup.sh` copies the ID from `claude-lock.json` into `deployment.md`. Until that step, the field that receives the ID is an empty list, `vault_ids: []`.